**We supply the server certificate for our Claude Enterprise MCP tunnel. To move to a new CA, I revoke the old one first and then upload the new one, right?**

That order would break the tunnel: revoking a certificate authority (CA) fails requests at once on installs still using it. Revocation comes last. After preparing for the replacement, work in this sequence:

1. Record the old CA's fingerprint.
2. Create the new CA.
3. Add the new CA to the tunnel, with an Owner.
4. Deploy a server certificate from the new CA on every install.
5. Stop serving the old certificate.
6. Test the tunnel with a tool call.
7. Have an Owner revoke the old CA once the test passes.